Code that works with an agent's memory stores through Amazon Bedrock, where Claude Managed Agents is in beta, has to follow its language's spelling of the resource. Python separates the words with an underscore, giving `client.beta.memory_stores`. TypeScript and PHP use camel case: `client.beta.memoryStores` and `$client->beta->memoryStores`. C# capitalizes each part in `client.Beta.MemoryStores`. Go and Java add a Bedrock step to the path, which produces `client.Beta.Bedrock.MemoryStores` in Go and `client.beta().bedrock().memoryStores()` in Java.